**I've got a work item from my Claude self-hosted environment in front of me, but I can't see which session it's for. The top-level `id` starts with `work_`. Where should I look?**

Look in the `data` field. In the Claude API (beta), a `BetaSelfHostedWork` object represents a unit of work in a self-hosted environment, and its top-level `id` identifies the work item itself. The actual work to perform is described by `data`, a `BetaSessionWorkData` object with two fields:

```json
"data": {
  "id": "session_...",
  "type": "session"
}
```

Here `type` is `"session"`, the type of work data, and `id` holds the session identifier, with a value such as `session_...`. The session you want is at `data.id`.